With `ant @completion`, the `ant` CLI for the Claude API generates completion scripts for four shells: bash, zsh, fish and PowerShell. In zsh, the generated script is redirected into a file named `_ant` in the first `fpath` directory:

```bash
ant @completion zsh > "${fpath[1]}/_ant"
```

Afterward, either restart the shell or run `autoload -U compinit && compinit`.